**Q: Could rolling back to Monday's backup wake up agents we shut off on Wednesday? We run Claude Managed Agents self-hosted.**

Yes, if they're scheduled deployments, the agents that your server runs at set times. A restore undoes any pauses and archives made after the backup was taken. A deployment that was active on Monday and paused or archived on Wednesday comes back active, and its schedule can restart.

That includes deployments you archived on Wednesday to stop a departed colleague's runs, so archiving doesn't protect you here.

The order of operations matters: restore the backup, pause the restored schedules, and only then start a server.